When fresh snow falls, hundreds of guests ask a ski resort's app nearly the same thing about lift openings. The backend already saved the passages it found for the first guest, so having Claude request another lookup adds nothing.

On the Claude Messages API, those saved passages can go straight into the user message as `search_result` blocks, each holding a `source`, a `title` and an array of text blocks. Direct placement suits four cases: cached results from previous queries, content pre-fetched by your own search infrastructure, content from external search services, and testing and development. The resort's team can therefore send hand-written passages the same way while trying out the chat screen.

Citations are disabled by default, so each block needs `"citations": {"enabled": true}`, and all search results in a request must share that setting. Managed Agents does not offer direct placement and accepts these blocks only in tool results.